Ten minutes before a meeting, a developer at a moving-quotes marketplace wants one security sign-off saved and instead reads "This attestation may have a comment that couldn't be loaded." She needs to know the order of moves.

On the Security posture page in claude.ai, the sequence is short. First, reload the page and try again. If the message is still there, contact the Anthropic account team; asking another member who can attest whether they see it too helps narrow the cause. Clearing the attestation belongs at neither stage. It deletes any comment on that attestation, the deletion cannot be undone, and it might not even end the message, which can remain on every attestation afterward. The blocked save leaves the attestation as it was, though any end date it has still arrives.